Claude Opus 4.8, whose model ID is `claude-opus-4-8`, is described in Anthropic's changelog as a step up from Claude Opus 4.7. The changelog names four areas of improvement: coding, reasoning, agentic skills and practical knowledge work. These gains come without a price increase, since Claude Opus 4.8 keeps the same rates of $5 per million input tokens and $25 per million output tokens.